**Our team spends most of its week on bugs rather than new features. Is Cognition thinking about that kind of work for Devin?**

It is. Walden Yan, Cognition's co-founder and CPO, told Anthropic that so much of software engineering is actually maintenance and fixing bugs, not building new software. He said that freeing up people's time by having Devin, Cognition's AI software engineer, automatically start responding to bugs would be massively helpful. Yan also said that, at the time of the interview, Cognition was seeing the new Claude models "getting quite good at using third-party MCPs to look at logs and incidents."